# Three levels of control over paginated lists

List methods in the Claude API are paginated: results arrive in pages rather than in one response. The Anthropic Python SDK offers three ways to read them, shown here with Message Batches and the synchronous client.

## Level 1: let the loop fetch pages

```python
from anthropic import Anthropic

client = Anthropic()

all_batches = []
for batch in client.messages.batches.list(limit=20):
    all_batches.append(batch)
```

The `for` loop moves through the items on every page and requests further pages as they are needed. With the async client, write `async for` in place of `for`.

## Level 2: step from page to page

```python
first_page = client.messages.batches.list(limit=20)

if first_page.has_next_page():
    print(first_page.next_page_info())
    next_page = first_page.get_next_page()
    print(len(next_page.data))
```

`.has_next_page()` tells you whether more results remain, `.next_page_info()` gives the details used to fetch them, and `.get_next_page()` performs the fetch. Async code puts `await` before the list call and before `.get_next_page()`.

## Level 3: read one page directly

```python
first_page = client.messages.batches.list(limit=20)

print(first_page.last_id)
for batch in first_page.data:
    print(batch.id)
```

Here `data` contains the items of this page only, and `last_id` is the cursor for the page that follows. The list call again takes `await` in async code.

## Choosing

Level 1 suits a job that needs every item. Level 2 suits code that decides after each page whether to continue. Level 3 suits code that wants the contents of a single page and its cursor.